An independent researcher studying online comments collects hundreds of one-line replies and wants to know which of them an AI wrote. She has been granted access to Claude watermark detection, the private-preview tool that checks text for the imperceptible watermark that supported Claude models embed in what they generate.

Short replies are a weak spot for this approach. A very brief passage may hold too little text to give a reliable signal, so a line that Claude wrote can come back without a detected mark. She should not file those unmarked one-liners as written by people, since the absence of a mark doesn't establish that. Where a mark is found, it tells her only that the text may have been generated or processed by Claude.